**What's in `telemetry/types/index.d.ts` in the Claude Code mods folder?**

That file is the noun contract of the `telemetry` mod, one of the seven plugins in `mods/` that ship inside Claude Code. A noun contract is the declaration file in which a mod that adds a noun to `$` keeps that noun's types. This one exports `Telemetry`, `TelemetryLogEntry`, `TelemetryMarkEntry` and further types, all named after the noun, and it declares `$.telemetry`. The noun has two events, `log` and `mark`, which the mod hooks so that a built-in or official plugin can record an event as a first-party analytics row.